An engineering operations manager wants three administrative chores in one script: adjusting how much traffic a workspace may send, handling the organization's settings for its coding assistant, and working with outside storage. She needs to know the oldest tool version that covers all three.

The Anthropic CLI (`ant`) added each to its Admin API coverage in a different release. Workspace rate-limit updates arrived in 1.43.0 (2026-10-19). Claude Code managed settings followed in 2.12.0 (2026-11-19). External Storage came in 2.13.0 (2026-11-23), as part of the Admin API beta.

Version 2.13.0 or later therefore includes all three, with External Storage added as a beta feature. If she is upgrading from 1.43.0, she crosses 2.0.0 (2026-10-21), whose support for API version `2026-10-21` was marked as a breaking change.